`fastMode` in `settings` changed its effect on Google Cloud's Agent Platform in version 0.3.354 of the Claude Agent SDK for TypeScript. After that release, sessions on the platform that pass `fastMode` run fast on Opus 5.6, which the release called the new default. Those sessions also bill at the fast mode price, so the change affects cost as well as speed.